**Worked example: scoring one cell of a model sweep**

`references/sweep.md`, the framework-agnostic Phase 2 guide of the eval-audit-and-sweep Claude Code skill (from the Code with Claude workshop "Picking the Right Model"), looks for the (model, parameters) cell with the best quality per dollar and per second. It holds that only measurement can identify that cell, which is almost never "the biggest model with everything turned on."

**Record per (cell, example) pair, at minimum:**

- `passed`, a boolean from the judge
- `input_tokens` and `output_tokens`, summed across all turns if the eval is agentic
- `agent_generation_seconds`, the sum of the agent's per-turn model generation time

The guide prefers generation time to raw wall-clock time. Wall-clock also captures retry backoff, user-simulator turns and tool execution, so it depends on how much parallelism the run was under.

**Aggregate per cell:**

```
pass_rate           = passes / n_examples
cost_per_task       = mean of (input_tokens * price_in + output_tokens * price_out) / 1e6
cost_per_success    = total_cost / passes
seconds_per_success = total_agent_generation_seconds / passes
p50_latency         = median agent_generation_seconds per task
```

Prices are the current per-model $/MTok rates.

**Illustrative numbers.** Suppose a cell runs 20 tasks, passes 10, costs $4.00 in total and spends 600 seconds generating. Its `pass_rate` is 0.5, its `cost_per_task` is $0.20, its `cost_per_success` is $0.40 and its `seconds_per_success` is 60. A second cell that passes 16 of the same 20 tasks for $4.80 costs more per task ($0.24) but less per success ($0.30). A cell with zero passes gets infinity for both per-success figures.

The guide calls `cost_per_success` and `seconds_per_success` usually the two numbers that matter most, because each folds quality and efficiency into one figure.